**What is Brian Impact Foundation, and what does it have to do with Claude?**

Brian Impact Foundation is a nonprofit focused on using technology to solve social problems. It does this in two ways: it awards grants to nonprofit organizations, and it supports individual innovators through fellowships. The link to Claude comes from an Anthropic customer case study, which lists the foundation as a small customer in the Asia Pacific region using the Claude Platform. In that case study, Anthropic describes how the foundation used Claude to help its team search for fellowship candidates and review their applications.